`io.modelcontextprotocol/tasks` is the Model Context Protocol (MCP) extension that holds tasks in the draft MCP specification, and SEP-2663 is the proposal for it. The draft takes tasks out of the core protocol and places them in this extension. Tasks, which let a client query the state and results of a request through a task ID, were first proposed in SEP-1686 (created 2025-10-20) and shipped as an experimental feature in the `2025-11-25` specification.